**Review comments: billing settings screen for Linked billing (Claude API, beta)**

*Context: this screen invites customers to use Linked billing, a beta feature of Claude Platform OAuth. A customer links their Claude organization to our app, and that organization pays for the usage we bill to it at its own rates.*

**1. The hand-drawn button.** The mockup has a custom "Connect Claude" button with colors we picked ourselves. Anthropic already publishes a "Link your Claude organization" button for Linked billing and supplies its HTML, CSS, colors, and logo. I suggest we start from those materials instead of redrawing them.

**2. The spend cap field.** Please remove it. A spend cap is the monthly US dollar amount that limits what our app can bill a customer, and customers set it on Anthropic's pages: first on the approval page at `auth.claude.com`, and later on the Linked platforms page in their Claude Console. Our app can't see the cap or how much of it has been used, so the "remaining budget" bar has no data behind it either.

**3. Missing role hint.** Add a line of text near the button. The person who approves needs the Admin or Billing role in the organization they link. The approval page uses whichever Claude account is signed in to the browser and lists only that account's organizations.

**4. "Check your inbox to confirm."** This copy depends on email, and Anthropic doesn't guarantee that an email is sent or delivered. Some organizations get none at all. The screen itself should tell the customer that they're linked.

**5. Release risk.** Claude Platform OAuth is a Beta Service. Endpoints, parameters, and behavior can change during the beta, and it might not be suitable for production use.